# How to question a failed Zoom Video SDK join

These steps follow "Video SDK Triage Intake (What to Ask First)", a reference in the video-sdk skill of the Zoom plugin. That plugin is a partner-built Claude plugin kept in the anthropics/knowledge-work-plugins repository on GitHub, and the reference is intended for reports such as "Video SDK isn't working" that arrive without enough context. The steps below apply its questions to a report in which a participant cannot join a session.

**Collect the session values.** Have the person copy and paste the `topic` / `sessionName`, the `userName`, and the `password` / `sessionPasscode` if the session uses one. Ask for the SDK version too, and for the UI Toolkit version if the toolkit applies to the app.

**Compare the session name across joiners.** The `topic` / `sessionName` must match exactly for everyone who joins the session, so set the pasted values side by side.

**Ask where the signature is generated.** Authentication uses a signature/JWT, and the reference says to confirm that it is generated server-side.

**Check the timing.** Because joins are failing, confirm the token's expiry and look for clock skew, which is a difference in time between clocks.

**Request evidence.** Ask for minimal reproduction steps and for SDK logs. The reference points to `general/references/sdk-logs-troubleshooting.md` for the logs. If the app runs on the web, also request the browser, the operating system and the console errors, and, if it is relevant, whether SAB/crossOriginIsolated is configured.